Which name counts as "the domain" puzzles the webmaster of a community theater. Its ticket site lives at `https://www.example.com`, it's adding login with Claude accounts, and he expects to prove ownership of `www.example.com`.

For a Sign in with Claude OAuth app (a beta feature), a domain is a hostname without a leading `www.`, and the app's domain is the domain of its homepage. The theater's app therefore has the domain `example.com`. The **Prove your domain** step in the Claude Console supplies a TXT record to add where the domain's DNS is managed.

The `www.` still matters for the hostname itself. On a live app, adding, removing, or changing the homepage's hostname, including `www.` or another subdomain, limits sign-in to test users until Anthropic approves it. Settle on the hostname before publishing.